To keep traffic predictable, a hotel group's in-house model proxy copies only the headers and body fields on an approved list and drops everything else. A developer is about to route an event-planning agent through it from a self-hosted Claude Managed Agents server, and the agent should keep its reasoning from earlier turns while a conference plan takes shape.

Two items have to get through such a model gateway in Claude API requests:

* the whole `anthropic-beta` header, not a trimmed part of it
* the `thinking.block_binding` request field

Together they let models keep their earlier thinking. Order matters as well: configure the gateway to forward both before restarting the servers with the new settings. For the hotel group, that means the proxy's owners add the header and the field to their list first, and the developer restarts the servers afterward.